# Questions and answers: limits, errors and usage reports in the TypeScript Agent SDK

**How do I tell a quota problem from a capacity problem?**
Compare the `SDKAssistantMessageError` values. A 429 against your quota is `'rate_limit'`. A 529, which the API returns when the server is at capacity, appears as `'overloaded'` on `api_retry` events. If the 529 ends the turn, the assistant message has `'server_error'` in its `error` field, not `'overloaded'`.

**What else can that error type hold?**
Apart from those three, the values are `'authentication_failed'`, `'oauth_org_not_allowed'`, `'account_on_hold'`, `'billing_error'`, `'invalid_request'`, `'model_not_found'`, `'max_output_tokens'`, `'cloud_credential_error'` and `'unknown'`. The `error` field on `SDKAssistantMessage` is optional.

**Does `'model_not_found'` always mean that no such model exists?**
No. It also covers a model that your account or deployment doesn't have available.

**Can my code get the `/usage` report as structured data?**
Sometimes. Send `/usage` as a prompt, and Claude Code answers with an assistant message that has the report text in `message.content`. On Agent SDK v0.3.273 or later, that message also carries `usage_report` (`SDKUsageReport`) if the session uses a claude.ai credential, the credential shows a known plan type or has the `user:profile` scope, and the account is not on usage-based billing. All three are required.

**Why is `usage_report` missing when I set `CLAUDE_CODE_OAUTH_TOKEN`?**
A token generated by `claude setup-token` has only the `user:inference` scope, so by default it doesn't qualify the session for the field.

**What should my code do when the field is absent?**
Use the text. API-key sessions, other sessions that miss a condition, and versions before v0.3.273 deliver the report without `usage_report`.